Implied claims, in the taxonomy of the marketing-claims-review skill from Anthropic's claude-for-legal repository (product-legal plugin), are claims the copy does not state outright but a reasonable reader infers. The skill says they often carry the same substantiation burden as express claims. It does not present that as a fixed rule: it tells the reviewer to research how implied claims are treated under the applicable advertising regime.